A hierarchical classification system routes support tickets through a mixture of classifiers instead of one Claude prompt that covers every intent. It is worth considering when there are 20 or more intent categories. The reason is prompt size: each increase in the number of classes expands the number of examples required, and a single prompt that holds all of them can become unwieldy.